The 11 limited write tools in Claude's Microsoft 365 connector are those for which users can't choose Always allow while the default limit applies, as it does in Team and Enterprise organizations that added the connector before November 9, 2026. Outlook has four: send an email, forward an email, send a draft, and set automatic replies. Calendar has four: create, change, delete, or respond to an event. Teams has three: send a chat message, post in a channel, and reply in a channel. Starting a new Teams chat isn't on the list and can be set to Always allow.